**minimal-plugin.md (plugin-structure skill)**

`minimal-plugin.md` is an example file in the plugin-structure skill, which belongs to the plugin-dev plugin in Anthropic's GitHub repository anthropics/claude-plugins-official. Its path is `plugins/plugin-dev/skills/plugin-structure/examples/minimal-plugin.md`. The skill ships three complete example plugins, and this file is the one that shows the simplest possible Claude Code plugin. It describes itself as "A bare-bones plugin with a single command," and the sample plugin it presents is named `hello-world`.